Trying out a Claude Agent SDK weather tool starts with putting the `get_temperature` tool, its server definition and the `query` call into one file, named `weather.py` or `weather.ts`. If the prompt asks about San Francisco, Claude calls the tool and the script prints a one-line answer with the current temperature. How you launch it depends on your setup. Pip users activate the virtual environment that contains the SDK and enter `python weather.py`. With uv the command is `uv run weather.py`, and TypeScript projects use `npx tsx weather.ts`.